# Worked Example: A Zoom App That Authorizes the User and Watches the Roster

Suppose an app built on the Zoom Apps SDK has two jobs: it completes In-Client OAuth authorization, and it tracks who enters and exits a meeting. The events reference in the zoom-apps-sdk skill of the partner-built Zoom plugin (anthropics/knowledge-work-plugins on GitHub) gives an event for each job, `onAuthorized` and `onParticipantChange`.

Two conditions govern the setup. Both event names must appear in the `capabilities` array given to `zoomSdk.config()`, and neither listener may be registered until that call has succeeded. The app therefore imports `zoomSdk` from `@zoom/appssdk`, awaits the configuration with `version: '0.16'`, and only afterward calls `addEventListener`.

```javascript
import zoomSdk from '@zoom/appssdk';

await zoomSdk.config({
  capabilities: ['onParticipantChange', 'onAuthorized'],
  version: '0.16'
});

zoomSdk.addEventListener('onAuthorized', (event) => {
  const { code, state } = event;
  // Send code to backend for token exchange
});

zoomSdk.addEventListener('onParticipantChange', (event) => {
  const { participants, action } = event;
  // action: 'join' | 'leave'
  // participants: [{ participantId, screenName, role }]
});
```

The first listener runs when In-Client OAuth authorization is finished. It receives `code` and `state`, and the app passes the code to its backend, where the token exchange happens.

The second listener runs whenever participants join or leave. Reading `action` tells the app which occurred, since the value is `'join'` or `'leave'`. The `participants` field is an array whose objects each hold a `participantId`, a `screenName` and a `role`.